# Which device and plan for which part of the Claude monthly recap

The monthly recap, Claude's review of how you use it, is available on Free, Pro, Max, and Ultra plans when memory is on, but not on Team or Enterprise plans. It is rolling out gradually. Some parts depend on your platform, plan, or layout.

**If you want a question to think over,** use Claude for iOS or Android. There, "A moment to reflect" offers three questions, and selecting one opens a new chat with it. To reach the recap, tap the menu button at the top left, tap your picture or initials at the bottom of the menu to open Settings, and tap "Reflect."

**If you want Claude to follow up on an aim,** you need Pro, Max, or Ultra. Under "Goals," you type a goal and Claude sets up a scheduled check-in on it with you. The Free plan lacks this part.

**If you want quiet hours or break reminders,** go to **Settings > Wellbeing**. The recap also has a shortcut named "Decide when Claude is off" on iOS and Android and in the older Settings layout on the web. In the older layout, "Set quiet hours and breaks" appears below the recap's activity chart.

**If your recap was saved in the older layout,** it shows AI fluency cards until you regenerate it: up to four on the web and Claude Desktop, and up to three on iOS and Android. Each card joins an observation to a next step, such as creating a skill or a project. The four skills are Delegation (what to hand off, and what to keep), Description (the context you give Claude), Discernment (weighing what comes back), and Diligence (how you represent AI use in your work).